**Q: My parser for the Claude Compliance API's local sessions list assumes the response is a bare JSON array. Is that right?**

It isn't. A successful call to `GET /v1/compliance/apps/sessions/local` returns HTTP 200 with a JSON object at the top level, and the local session objects are in an array under its `data` field. Read `data` first, then iterate. This abbreviated response shows only two of a session's fields:

```json
{
  "data": [
    {
      "type": "compliance_local_session",
      "product_surface": "cowork"
    }
  ]
}
```

The array holds one page of sessions, ordered by `created_at` descending. To continue, pass the response's `next_page` cursor as the `page` query parameter. That cursor is null when no further page exists, and pagination only moves forward.